Following a colleague's notes on organizing tasks into projects, a grant writer named Tomás gets stuck early. The notes mention choosing between "Chat" and "Cowork" in the message box, and his message box shows neither option.

Tomás has the new Claude experience, which combines chat and Claude Cowork. A message box that no longer shows "Chat" and "Cowork" options is the sign of it. This experience is available on Pro, Max, and Ultra plans. On Team and Enterprise plans, it is available where Chat and Cowork unified is turned on.

Some steps for working with projects may look different in the new experience, so Tomás should expect his screen to differ in places from notes written for the separate Chat and Cowork options.